A genealogy app is trialling Claude Fable 5.2 on a tenth of its users, whose family-tree investigations run for weeks. The rollout plan assumes that any saved conversation can move forward to the new model or roll back to Claude Fable 5.1 with its reasoning intact.

Only the forward move preserves it. Thinking blocks hold the reasoning a model produced in earlier turns. Claude Fable 5.2 reads blocks from earlier models on the Claude API and, where offered, Google Cloud Vertex AI. No model released earlier reads Claude Fable 5.2's blocks, and that includes Claude Fable 5.1.

The team should therefore keep a migrated conversation on `claude-fable-5-2` and apply any rollback to new conversations. Account matters as well: Claude Fable 5.2's thinking blocks work only in the account that produced them or one linked to it.